`IZoomVideoSDKCanvas` lets the Zoom Video SDK for Windows render video directly to an application's window handle (HWND). The Windows API reference in the Zoom plugin of Anthropic's knowledge-work-plugins repository marks it "Recommended for most apps." `subscribeWithView(hwnd, aspect, resolution)` starts rendering to the HWND and `unSubscribeWithView(hwnd)` stops it. `setAspectMode(aspect)` changes the aspect ratio, and `setResolution(resolution)` changes the resolution. Each of the four returns `ZoomVideoSDKErrors`.

```cpp
IZoomVideoSDKCanvas* canvas = user->GetVideoCanvas();
canvas->subscribeWithView(hwnd, aspect, resolution);
canvas->setResolution(resolution);
canvas->unSubscribeWithView(hwnd);
```